A karaoke app on Google Cloud writes custom parody lyrics with Claude Opus 5.6 while singers wait on stage. The developer wants quicker output and has pasted $8 and $40 into the budget without checking which Google Cloud offering the app uses.

Quicker output means fast mode, which delivers up to 2.5x higher output tokens per second at premium pricing. For Claude Opus 5.6, the party that sets the price depends on the offering. Anthropic's listed rate of $8 per million input tokens and $40 per million output tokens applies on Claude Models on Google Cloud (Anthropic managed).

On Claude Models on Google Cloud (Google managed), a partner-operated platform where the cloud provider sends the invoice, Google Cloud sets fast mode prices, Opus 5.6 included. If the app runs there, the budget needs figures from Google Cloud's own price list instead.